Before requesting an organization-wide admin token for the Claude Console from a terminal, confirm your role and your tooling. Your role in the organization has to be admin. Your copy of Anthropic's command-line tool has to be current, which you can verify by opening the GitHub releases page at github.com/anthropics/anthropic-cli/releases and checking whether its newest entry matches what `ant --version` reports. With both conditions met, you can use the `ant` CLI to sign in with the `org:admin` scope.